Beta status and coverage of all models: those are the terms for giving an agent built-in shell, file and web tools on the Claude API. A team that builds on Claude Platform on AWS instead gets identical terms. In either place, the tools belong to the agent toolset of Claude Managed Agents, and the API that provides them is the Managed Agents API.